If a page should offer "Link your Claude organization" with the Claude logo in front, the HTML is an anchor to the back-end route that starts the approval, with the SVG abbreviated here:

```html
<a class="claude-button" href="/claude/billing/link"><svg ...>...</svg> Link your Claude organization</a>
```

Class and logo match those of the Claude sign-in button, and the anchor needs the Claude button CSS for its look. This is Anthropic's sample for the Linked billing button in Claude Platform OAuth, which is in beta and might not be suitable for production use.